**Q: We're doing a same-stack upgrade with the code-modernization plugin. My understanding is that something already failing on the old runtime is supposed to be reproduced rather than repaired. Have I got that right?**

A: Yes. In an uplift, the plugin's term for a same-stack upgrade, what fails on the source runtime counts as part of the oracle, the reference behavior to match, so it is reproduced, not fixed. The live pane's x-ray note, which is context attached for the model when Claude reads a legacy file, carries this information. In an uplift the note holds the module's baseline (what the tests did on the old runtime), where the module stands in the working copy, and the deltas that the delta catalog cites the file under.